Connectors, which give Claude access to outside apps and services, work across Claude, Claude Desktop, Claude Code and the API, where they are used via the MCP Connector. Availability depends on the type. Web connectors are open to all users on Claude, Cowork, Claude Desktop and Claude Mobile, on both iOS and Android. Desktop extensions are available to all users on Claude Desktop.